**Q: If I disable a model in the middle of the workday, what happens to people who are chatting with it right then? We're on Claude Enterprise.**

An open conversation or session using that model falls back to the member's default model the next time they open it. A member who sends a message while you're making the change gets an error saying the model isn't available, along with a prompt to switch. Lowering a model's effort cap (its maximum computation per response) plays out differently: if the member has a higher level selected, their next message on that model uses the new maximum.